`system`, `tools`, and earlier entries in `messages` are the three parts of a Messages API request that a Claude Haiku 5.5 thinking block relies on. The block, which carries the model's reasoning, remains valid only as long as all of that preceding content is unchanged. Conversations should therefore be append-only, growing at the end with nothing rewritten. The API's test of the preceding content is called the prefix check. Failing it might return a 400 error and might not, so an application needs to identify and handle both outcomes.